`Error: File {path} already exists` is the reference response when a `create` command in the Claude API memory tool names a file that is already stored. Your handler, the code in your application that runs memory commands, should be ready for this case, because the tool description given to Claude says that `create` "creates or overwrites" a file. Sending the error is one of two acceptable designs. The other is to overwrite the existing file with the new `file_text`, which is also a valid implementation choice.